Hundreds of warnings pile up in the logs of a board-game rental service. Its new script reads every activity from the Compliance API and complains whenever a record lacks a position in the tamper-evident history. Nearly all the complaints concern activities that could never have one.

On the Activity Feed, `GET /v1/compliance/activities`, that position is the integer field `transparency_log_leaf_index`. It points into the organization's transparency log, a beta part of Access Transparency. Exactly two activity types can have it: `anthropic_access` and `cmek_preserve`. They have it whenever the event has a leaf, meaning an entry in the log. Every other type goes without it, always.

Filtering on type first removes the noise:

```python
LOGGED_TYPES = {"anthropic_access", "cmek_preserve"}
candidates = [e for e in events if e["type"] in LOGGED_TYPES]
```

Here `events` is the list of parsed activity records, and only `candidates` need the position check.